An invoice-extraction service forces Claude to call its `record_invoice` tool so that every result arrives in a fixed shape. After the model ID changes to `claude-fable-5-1`, each request fails with a 400 error.

The cause is `tool_choice`, the parameter that governs tool selection. Claude Fable 5.1 and Claude Mythos 5.1 don't support the `tool_choice` types `any` and `tool`, and both return a 400 error. The types `auto` and `none` work as before.

What the service really needs is data that matches its schema, and two other features provide that on these models: strict tool use and structured outputs. To fix the requests, the developer changes the `tool_choice` type to `auto` and uses strict tool use to guarantee that the tool inputs conform to the schema. Structured outputs are the alternative route to the same guarantee.